# Code review: a custodian export against the Compliance API

A developer at a Claude Enterprise organization submitted this cURL request. It is meant to follow new activity in the claude.ai chats of one custodian, a named user under a legal hold.

```bash
curl --fail-with-body -sS -G \
  "https://api.anthropic.com/v1/compliance/apps/chats" \
  -H "x-api-key: $ANTHROPIC_COMPLIANCE_ACCESS_KEY" \
  -H "anthropic-version: 2026-10-21" \
  --data-urlencode "user_ids[]=user_01WxYzAbCdEfGhJkMnPqRsTu" \
  --data-urlencode "order_by=updated_at" \
  --data-urlencode "updated_at.gte=2025-06-01T00:00:00Z"
```

**Comment 1: the sort is invalid.** Once `user_ids[]` is present (1–10 values, taken from List organization users), List chats always orders by `created_at`. Sending `order_by=updated_at` produces a 400 error.

**Comment 2: the bound is deprecated.** Removing `order_by` is not enough. Any `updated_at.*` bound next to `user_ids[]` is rejected with a 400 error after September 22, 2026.

**Suggested fix.** Drop the user filter, walk the whole organization by update time, and keep the chats whose `user.id` matches a custodian.

```bash
curl --fail-with-body -sS -G \
  "https://api.anthropic.com/v1/compliance/apps/chats" \
  -H "x-api-key: $ANTHROPIC_COMPLIANCE_ACCESS_KEY" \
  -H "anthropic-version: 2026-10-21" \
  --data-urlencode "order_by=updated_at" \
  --data-urlencode "updated_at.gte=2025-06-01T00:00:00Z" \
  --data-urlencode "limit=100"
```

**Comment 3: expect repeats.** Under this ordering, a chat returns ahead of a saved cursor after a new message, a move into or out of a project, or a deletion in claude.ai. A rename might not resurface it. Process results idempotently by chat `id`.

**Comment 4: a one-time export can keep the filter.** For creation-ordered output, `user_ids[]` with `created_at.gte=2025-06-01T00:00:00Z` is valid, and it pages with either `after_id` or `before_id`.